**Q: I'm a developer who lives in the terminal. If I get the Claude Max plan, do I have to buy a second subscription for Anthropic's coding tool?**

No second subscription is needed. The tool you mean is Claude Code, which is used for terminal-based coding workflows, and access to it is one of the benefits of the Claude Max plan. Max works as one unified subscription, so the same individual plan that you use to work with Claude also covers your use of Claude Code in the terminal.